Basic linting (automated checks for programming style and errors) and static analysis tools were useful to development teams, but "they couldn't understand code context or provide nuanced feedback, unlike human reviewers." That assessment came with a list of three things teams struggled with: bottlenecks in manual review, quality checks that were inconsistent, and technical debt that kept growing. The speaker was Aravind Putrevu, CodeRabbit's Developer Relations Lead, quoted in Anthropic's case study of how CodeRabbit uses Claude.